# A letter to a new teammate about what goes back to the Claude API after a web search

Welcome aboard. You will be working on the code that builds follow-up requests to the Claude Messages API, so here is what must survive the round trip when the web search tool is involved.

First come the opaque strings. Each search result has `encrypted_content`, which the API decrypts on later requests to restore the results in Claude's context. Remove it or alter it and the request is refused with a 400 validation error. Each citation has an `encrypted_index`, which also has to be passed back in multi-turn conversations. The simple rule is to resend the assistant's content blocks exactly as they arrived. Citations offer little to trim anyway: `cited_text` runs to 150 characters at most, and it does not count toward input or output tokens, nor do the citation's `title` and `url`.

Next are unfinished turns. When `stop_reason` is `"pause_turn"`, a long-running search turn was paused, and the paused assistant message goes back unchanged in a new request. When it is `"tool_use"` because web search and one of our client tools were called in the same parallel group, the search is still pending. We return our tool results, and the API runs the search in that next request.

Last is a beta feature. For requests that enable Resumable Messages, the way to continue after `pause_turn` is the response's resumption token. If a continuation enables Resumable Messages and omits the token, a 400 error can come back, so look for the token as well as `encrypted_content` when a follow-up is rejected.